A developer asks a release agent to deploy, then remembers that the release note is due and wants the draft now, not once the deploy is over. One session can deliver both when the client starts the slow custom tool in the background and messages the agent in the meantime. The Claude Managed Agents feature that makes this possible is called async tools, and it is part of the Managed Agents beta.